**Our nightly job assembles prompts of wildly different sizes. I want it to know roughly what the input will cost ahead of sending each one to Claude. Which Claude API feature is that?**

Token counting is the one built for the step before the request. In the TypeScript SDK, call `client.messages.countTokens` with the planned input. It returns an object, and the `input_tokens` field on that object holds the number of input tokens.

```typescript
const countResponse = await client.messages.countTokens({
  model: "claude-opus-5-6",
  messages: messages,
  system: system,
});
console.log(countResponse.input_tokens);
```

Multiply that number by your model's price per input token to get a likely input cost, and let the job decide whether to go ahead with `client.messages.create`. The figure is an estimate of input only.